The billing script that a new hire inherited at a veterinary-clinic software company calls two addresses she has never seen, and she wants to know whether they are still supported. The addresses are `/v1/organizations/usage_report/messages` and `/v1/organizations/cost_report`.

Together they form the Usage and Cost API on Claude Platform. The first returns usage reports and the second returns cost reports. The API is labeled legacy, and it is supported for Claude Console organizations. Her company manages its Claude API access through a Claude Console organization, so the script rests on supported endpoints.

The answer would differ for a Claude Enterprise organization on claude.ai, where neither endpoint is available and the Usage and Cost Analytics API is used with an Analytics API key. That newer API, which is in beta, is also the one to pick for new integrations.